Organizations in nCino Mortgage have a create tool and a get tool available from Claude, named `ncino_mortgage_create_organization` and `ncino_mortgage_get_organization`. Two further tools built on the verb get are `ncino_mortgage_get_my_company` and `ncino_mortgage_get_job`. An administrator finds all four in the tool list of nCino Mortgage Admin MCP, the Claude marketplace plugin for managing users and restructuring the org through conversation.